**`structuredContent` from MCP servers in the Python Agent SDK**

`structuredContent` is an optional JSON object on a tool result, separate from the `content` array. In the Python Claude Agent SDK it can be returned by a standalone MCP server or by an in-process `mcp.server.Server` passed in an `McpSdkServerConfig` (Python Agent SDK 0.2.140 or later). When a call to either server succeeds and the object is non-empty, Claude receives that JSON in place of any text blocks in `content`. Handlers using `@tool` are not covered, as that decorator doesn't forward the object.